**`INGRESS_TRAFFIC_INTERNAL_ONLY` in the Claude Gateway Terraform module**

`INGRESS_TRAFFIC_INTERNAL_ONLY` is the default ingress value of the Claude Gateway Terraform module for Cloud Run, which lives at `examples/gateway/gcp/terraform` in the anthropics/claude-code repository. Under this value the deployed gateway service has no public URL.

```hcl
ingress = "INGRESS_TRAFFIC_INTERNAL_ONLY"
```

Clients reach the service in one of two ways: from inside the VPC, or through private-access networking that has to be set up separately from the module.